Some values that a bootstrap server delivers to Claude Desktop on 3P (third-party) wait for the user's approval before they apply. Approval is skipped when machine-scoped device management set the server's address, and `trustBootstrapDelivery` can override the default. Values from an MDM profile, the local configuration file or the Enterprise Admin Console never need it. The rule covers the Foundry keys `inferenceFoundryResource`, `inferenceFoundryBaseUrl`, `inferenceFoundryTenantId` and `inferenceFoundryClientId`, the Vertex key `inferenceVertexCredentialsFile`, and the Claude Models on Google Cloud keys `inferenceAnthropicGoogleCloudProjectId` and `inferenceAnthropicGoogleCloudWorkspaceId`. Each of them carries the label "Consent required".